A contractor has just joined a project that embeds Zoom meetings in Android, iOS, macOS and Unreal clients. He wants to know which of the Zoom plugin's skills to work through, and in what order.

In the partner-built Zoom plugin for Claude, the "Native Meeting SDK Multi-Platform Delivery" use case gives a skill chain, a numbered list of the plugin's skills for this job:

```
1. meeting-sdk
2. meeting-sdk/android
3. meeting-sdk/ios
4. meeting-sdk/macos
5. meeting-sdk/unreal
6. oauth
```

The root `meeting-sdk` skill comes first, followed by one skill for each native stack in the order Android, iOS, macOS, Unreal. The `oauth` skill closes the chain. For deeper detail, the use case also points to the Meeting SDK Root Skill and to a reference map for each of the four platforms.